Someone who checks a text or file and gets no positive result cannot conclude that a person made it without AI. Marks disappear or never appear for ordinary reasons: the wording was reworked, the passage was too brief to give a reliable signal, the file lost its metadata, or that kind of marking wasn't supported where the content was produced. Anthropic lists this among the limitations of Claude's machine-readable marks, meaning its embedded text watermarks and its Content Credentials (C2PA) on files.